**My cluster side is done, and now I'm clicking around the Claude Console trying to work out where to tell Anthropic about it. Also, could I script this part?**

Open the Workload identity page at `platform.claude.com/keys/workload-identity`, click **Connect workload**, and pick the **Kubernetes** tile. The wizard sets up Workload Identity Federation (WIF) for the cluster in three steps: it registers the issuer that signs your pods' tokens, creates an Anthropic service account, and creates a federation rule that maps matching tokens to that account.

Scripting works too. The values you would type into the wizard can be sent to the Admin API instead. Before starting, check your access: the setup requires permission to create service accounts, federation issuers and federation rules in your Anthropic organization.